A head of security at a software vendor has three requests on his desk: analysts want scan results in their reporting tool, developers want to patch and close issues in one place, and the on-call group wants instant alerts. Claude Security, in beta for Claude Enterprise accounts, has one connection for each.

- The Claude Security API pulls findings into ticketing, vulnerability management, and reporting tools and resolves them from there. It starts with a personal access token created in Claude Security settings.
- The Claude Security connector lets an engineer pull up, fix, and resolve a finding in one Claude or Claude Code session.
- Webhooks, created in Claude Security settings, push new-finding events in real time to tools like Slack or Jira.